A cloud identity engineer is setting up Claude Desktop to reach Claude through Vertex with Workforce Identity sign-in. Her company's OIDC (OpenID Connect) identity provider refuses the sign-in request because it includes the `offline_access` scope, which her app registration does not grant.

Claude Desktop v1.17377.1 (2026-06-30) added a boolean subfield for this case: `inferenceVertexWorkforceOidc.omitOfflineAccess`. When it is `true`, Claude Desktop omits `offline_access` from the OIDC scope request.

With device management (plist or registry), she sets the subfield inside the `inferenceVertexWorkforceOidc` key. In a local configuration file or bootstrap remote configuration, it nests under `inference.credential.oidc`:

```json
{
  "inference": {
    "credential": {
      "oidc": {
        "omitOfflineAccess": true
      }
    }
  }
}
```